An operations manager at a furniture company keeps a list of the freight chores that fill his team's week: looking up ports, checking where cargo is, comparing prices and placing bookings. He wants to know how many of them a single Claude add-on could cover.

The Flexport plugin in the Claude marketplace addresses that list. According to its marketplace listing, the plugin helps users do five kinds of work through Anthropic:

- search logistics reference data
- track and browse shipments
- review quote requests and pricing
- request rates
- create freight bookings

Each chore on his list falls under one of these. Looking up ports belongs to reference data, where the plugin lists `network_search_ports`, and placing bookings belongs to the last item, where it lists `rates_instant_book` and `rates_book_without_rate`.